**Q: Checking my reading of the `jwks` fields on an Anthropic federation issuer: `discovery_base` is for when discovery happens somewhere other than the issuer URL. Yes? And what do the other two key modes hold?**

That reading is right. In the Anthropic Terraform provider's `anthropic_federation_issuer` data source, `jwks` describes how signing keys are obtained, and `jwks.discovery.discovery_base` is a String that is set when the discovery URL differs from `issuer_url`.

The other two modes each have their own field. `jwks.explicit_url.url` is a String giving the JWKS (JSON Web Key Set) endpoint. `jwks.inline.keys` holds the inline JWK objects, and its type is String rather than a list or nested object. All of these fields are read-only.